**Forbidding an action outright in Claude Code**

Some boundaries call for more than a prompt: the action should never happen, whatever auto mode's classifier would conclude and whatever intent the user expresses. Claude Code handles this with a rule that stops the matching action ahead of the classifier, which is the component that screens tool calls in auto mode. Neither party can reverse that block. Rules of this kind go in `permissions.deny`.